**Where device sign-in state and rate-limit counters live**

Device sign-in and rate-limit counting both depend on a database, and a modest one is enough: even the smallest tier of a managed Postgres service qualifies. Adding `?sslmode=verify-full` to the URL is the recommended way to use TLS. The minimum release is PostgreSQL 11, but running on 11, 12 or 13 is possible only when the server has Claude Code v2.1.290 or newer. This is the storage prerequisite of Claude apps gateway.